**New to accessibility here. Is there something in the Social Posts Skills - Automations.app plugin that can check whether my posts are easy for everyone to follow?**

There is a skill for that, called social-accessibility-review. The plugin's Claude marketplace listing says it reviews three kinds of material: organic post copy, visual briefs and captions. It checks them for content that is clear, inclusive and understandable. The skill is also described as providing actionable corrections, so a review of a draft caption or a visual brief is meant to come back with specific changes to make.